# Pull request: values file changes for the move from 0.14.0 to 0.20.0

**Scope.** This sample pull request prepares a Kubernetes deployment of self-hosted Claude Managed Agents. It covers the Helm settings and names that changed after 0.14.0 and 0.15.0. The server values file is `cma-server-values.yaml`, and each environment has a sandbox values file such as `cma-values.yaml`.

**Server values file**

- Adds `earlierNames` set to `true`. `helm upgrade` requires this setting, and our server Deployment is named `cma-onprem`. A Deployment named `cma-server` would take `false`. The setting stays for later upgrades, and with `true` our commands use the earlier object names.

**Server settings**

- Deletes `inference.attribution`. The server doesn't start while that setting or `CMA_INFERENCE__ATTRIBUTION` is present. On the new release, each model call to the Claude API includes the session, agent, and environment IDs.

**Every sandbox values file**

- Adds `egress.mode`, which `helm upgrade` requires once we leave 0.14.0. We chose `publicInternet` with `egress.clusterCIDRs` and `egress.cmaServer`, the combination that keeps the old default.
- Sets `sandbox.idleTimeout` to `30m`. Our build agents leave processes running, and `30m` was the old default. Without the setting, an idle sandbox ends after about 5 minutes and its processes end with it.

**Outside the chart.** The name `cma-onprem` becomes `cma-server` after 0.15.0. This change updates two scripts that name a command, one import of an SDK helper package, and an alert that matched the old command name.

**Note for reviewers.** No environment here uses `egress.mode: gateway`. An environment that does must name the server's Services in its sandbox values file, or `helm upgrade` fails.